`oauth_scope: org:admin` on a Workload Identity Federation (WIF) federation rule places a requirement on the rule's target. The targeted service account must have `organization_role` set to `admin`. On Claude Platform, a federation rule binds an issuer to a service account, and the tokens minted through it act as that account. Anthropic grants the `org:admin` scope only to users and service accounts with the admin role.